**Allowed network hosts** in Claude for Government is a list of hostnames that tools may reach, for example to install packages or fetch web pages. It applies to Claude Desktop and Claude Code, and its default is **None listed**. The list covers web fetch and shell commands in Chat and Cowork (longer tasks Claude works through on its own), inline visualizations, sandboxed shell commands of Code sessions on macOS and Linux, and those of the Claude Code command-line tool while **Shell command sandbox** is **On**. Web search, connectors, and the app's own connections do not use it.